Editing the workflow file is only half of the work when a GitHub Actions job should call the Claude API with short-lived tokens. That edit covers what GitHub needs: the `id-token: write` permission and a step that saves the OIDC identity token (a signed JWT) to a file such as `/tmp/gha-jwt`. Your Anthropic organization needs three resources as well, namely a registered federation issuer, a service account and a federation rule that matches the token's claims. The two halves together make up Workload Identity Federation (WIF) for GitHub Actions.